The session-level `usage.list_cost` is the authoritative cost figure for a Claude Managed Agents (beta) multiagent session, in which a coordinator and its subagents each run in a separate thread. Threads can report a `usage.list_cost` too, but those figures do not sum to the session's. There are two reasons: the session figure additionally includes session running time, and each figure is rounded independently of the others.